**How many requests does a consultation between two Claude models take?**

Usually one. Your application posts to `/v1/messages`, and a follow-up request is needed only if the turn pauses mid-call and has to be resumed. Everything else is handled by Anthropic. The higher-intelligence advisor model runs server-side in its own inference pass, reading the executor model's transcript as quoted context. The executor then gets the advice in an `advisor_tool_result` block and resumes writing its response. This server-side flow belongs to the advisor tool, in beta on Claude Platform.